Six weeks before launch, a crowdfunding startup still has no way to screen campaign descriptions and backer comments. The engineering lead has priced two options: training a custom classifier, or contracting a team of reviewers. Neither fits the budget or the calendar.

Claude is a good choice for content moderation when the goal is a cost-effective and rapid implementation. Traditional machine learning methods require significant engineering resources, ML expertise and infrastructure costs, and human moderation systems cost even more. With Claude, a sophisticated moderation system can be operational in significantly less time and at a much lower cost.

The startup's first step is to write examples of campaigns and comments that should be flagged and ones that should not, including edge cases. Reviewing those examples yields a list of moderation categories, and a prompt then defines the moderation needs for Claude.